During a code review, a senior developer finds that a new teammate has added a Terraform lookup of whether their organization's Compliance API is enabled. The block has nothing between its braces, and the reviewer wonders whether an input was forgotten.

```hcl
data "anthropic_compliance_settings" "org" {}
```

The empty block matches the documentation. In the Anthropic Terraform provider, which is public beta software, the documented schema of the `anthropic_compliance_settings` data source lists no required arguments and no optional ones. Its only top-level attribute is `state`, which is read-only, so the configuration reads it and does not set it. The type of `state` is Attributes, meaning that it has a nested schema of its own, and its description is "Whether the Compliance API is enabled for this organization." The teammate's code reaches the result at `data.anthropic_compliance_settings.org.state`.